On his first morning with a beekeeping supply shop's codebase, Idris has one ticket: have an autonomous helper tidy up the product catalog files. He doesn't know what to set up first. Claude Managed Agents, Anthropic's beta agent harness on managed infrastructure, has a five-step order of work.

1. Create an agent, which defines the model, system prompt, tools, MCP servers and skills.
2. Create an environment, which sets where the agent runs: a cloud sandbox or a self-hosted one.
3. Start a session that references both the agent and the environment configuration.
4. Send user messages as events and stream the results back through server-sent events (SSE).
5. Steer the agent with more user events while it runs, or interrupt it to change direction.

Idris's instruction to tidy the catalog goes out at step four.